Samuel's unattended CI script asks Claude Code to fix lint errors, but some actions never happen and nobody is asked for approval. The script calls `query()` from the TypeScript Agent SDK with no permission handling configured.

That outcome is by design. A `query()` that sets neither `canUseTool` nor `permissionPromptToolName`, just like a bare `-p` run, denies any tool call that would have prompted. The exception is a call that a `PermissionRequest` hook allows, so adding such a hook is one way to let chosen calls through.

To see what is being refused, Samuel can watch for `SDKPermissionDeniedMessage` (`type: "system"`, `subtype: "permission_denied"`). In this setup it reports the would-have-prompted denials as well as those Claude Code decides on its own, apart from denials on the `PreToolUse` hook path. His version matters: before v2.1.223, Claude Code didn't emit the event in runs without a callback.